Context7, the Claude marketplace plugin that provides Upstash's MCP server for up-to-date documentation lookup, showed an install count of 417,801 on its listing. The plugin pulls version-specific documentation and code examples from source repositories into an LLM's context by way of a hosted remote server.